During live incidents, analysts use a chat console built on Claude Mythos 5.2 and watch long answers arrive more slowly than they would like. The developer has considered switching to another model, but the team, which is verified to use Claude Mythos 5.2, wants to keep it.

Fast mode addresses this situation. It delivers faster output from Claude Mythos 5.2 in Messages API requests, so the console can stay on `claude-mythos-5-2`, whose comparative latency is otherwise rated Moderate within the current lineup. The trade-off is cost, because fast mode comes at premium pricing. The base rates of $8 input and $40 output per million tokens should therefore not be used to budget it. A sensible split is to use fast mode for the console's Messages API requests, where someone is waiting, and leave background reports at base pricing.